Turning off a customer's eligibility mark is the wrong move when that customer is switching from Enterprise Frontier Safeguards (EFS) to zero data retention (ZDR) on Claude Platform. ZDR is covered by the same mark on the user profile, so the platform keeps it and changes only where the requests go. Before rerouting, the platform checks whether the rules for stopping ZDR apply to the customer. When they don't, the destination is the workspace for ZDR traffic.